`input_transformations` is the response field that lists thinking blocks dropped for coming from another account. Claude Fable 5.2 and Claude Mythos 5.2 blocks work only in the producing account or a linked one, and the API otherwise drops them while the request still succeeds. The listing requires the `thinking-binding-controls-2026-08-01` beta header and is available on the Claude API and Claude Models on Google Cloud (Google managed). Each dropped block appears with:

```text
reason: "organization_binding_mismatch"
```